Letting the tunnel software generate and renew its own certificates brings a beta API into the deployment. In a Claude Enterprise MCP tunnel, which gives claude.ai members access to private Model Context Protocol (MCP) servers, the proxy needs a server certificate signed by a certificate authority (CA) that Anthropic can verify. Unless you supply your own certificates, `setup`, the stack's setup component, does this work and relies on the tunnel certificate API, which is in beta.